An IT administrator, Gareth, gets a ticket from a Windows user: Claude Code rejects the department's file server folder, `\\server\share`, as a place to work, though the folder opens fine elsewhere. Gareth suspects an outage or a typo.

The refusal is deliberate. Since v2.1.257, Claude Code doesn't add network paths as working directories. Merely looking up a network path can contact the host that it names, and on Windows that contact can send the user's credentials to the host. For that reason Claude Code refuses the path without looking it up, so the message says nothing about whether the server is reachable.

Gareth replies with the supported route for Windows, which is to map the share to a drive letter and pass it at launch. In PowerShell:

```powershell
net use Z: \\server\share
claude --add-dir Z:\
```